Claude Desktop settings in Claude Enterprise can be handled by admins without a device management push for the most-used settings. Owners manage Claude Desktop settings in Organization settings, which was in beta as of November 5, 2026. To help prevent shadow IT, admins can block personal and other outside Claude accounts in Claude Desktop on managed computers. Owners can also limit which workspace folders people can use with Claude.